A copywriting tool restarts long conversations from a summary, but writers keep saying "tweak that last headline", and a summary may not hold its exact wording. The developer wants the latest exchanges carried over verbatim.

Threshold compaction on message threads (beta headers `message-threads-2026-08-12` and `compact-2026-01-12`) allows this. When a thread reaches its token trigger, the API returns a `compaction` block, and the app creates a new thread whose first message is an `assistant` message with only that block. Recent turns can be added word for word after that message, and the list must end with a `user` message.

On models with preserved thinking, the added turns should leave out their `thinking` and `redacted_thinking` blocks. Compaction on threads is available on the Claude API, Claude Platform on AWS, and Claude in Microsoft Foundry.